A university library's chatbot has a shared code layer meant to work with several model vendors. It labels every message as one of four kinds: person, model, tool or function. The developer adding Claude wonders which label a catalogue lookup's output should get.

On the Claude API, that output goes in a `user` message. Some APIs separate tool use or give it special roles like `tool` or `function`; the Claude API builds tools directly into the `user` and `assistant` structure. Claude's request to run the lookup is a `tool_use` block in an `assistant` message, and the answer is a `tool_result` block whose `tool_use_id` repeats that block's `id`:

```json
{
  "role": "user",
  "content": [
    {
      "type": "tool_result",
      "tool_use_id": "toolu_01A09q90qw90lq917835lq9",
      "content": "2 copies on shelf"
    }
  ]
}
```

The result message must immediately follow the `assistant` message that made the call.